Once a customer picks a model, a bike-fitting studio's chat assistant should be able to calculate saddle height, a tool the backend only learns about at that moment. On the Claude API, the beta `inline-tools-2026-09-15` covers this without touching earlier requests.

Send `tools` exactly as the first request did, and append one system message containing a `tool_addition` block. Its `definition` holds the complete `tools` entry:

```json
{
  "role": "system",
  "content": [{
    "type": "tool_addition",
    "tool": {
      "type": "tool_definition",
      "definition": {
        "name": "saddle_height",
        "description": "Suggest a saddle height from an inseam length.",
        "input_schema": {
          "type": "object",
          "properties": {"inseam_cm": {"type": "number"}}
        }
      }
    }
  }]
}
```

The same pattern redefines an existing tool whose description or schema has changed. Do not place it directly after a paused assistant turn, and leave it in the history unedited afterward.